Check the SMTP server's certificate first when you choose how to name that server in self-hosted Claude Managed Agents. The Managed Agents server connects only with STARTTLS, and the certificate on the other end must match the hostname or IP address that you configure. On Docker Compose, the instruction is to give the hostname in full, as in `smtp.example.com`. The setting that holds this name is `mail.host`, whose environment variable is `CMA_MAIL__HOST`.